**Q: I keep seeing "Claude Ship" mentioned and I'm new to all this. Is it one bot, or several things bundled together?**

It is three parts. Claude Ship consists of Code Review, PR Steward and Claude Approvals. When Claude Ship launched on November 23, 2026, Code Review was already generally available, while PR Steward and Claude Approvals were new agents in public beta. Together they follow a pull request through review, fix and approve until it is ready to merge. PR Steward works on failing checks, merge conflicts and review feedback, and Claude Approvals applies an approval policy that your team writes as a file in the repository.